**Recording the conditions behind a Claude API latency figure**

A latency figure depends on choices: which wait was timed and at which percentile, what quality had to hold, how much could be spent, which platform was used and what was in scope. The place and time of the baseline measurement matter too, since latency varies with traffic load and time of day. A Claude API latency report gathers all of these under the heading "What was assumed".